Backers on a crowdfunding site leave comments under each campaign, and moderators read the flagged ones the next morning. The site still sends every comment to the Claude API in its own request the moment it arrives, and the monthly bill keeps rising with traffic.

Since nobody acts on a verdict until morning, this site does not need real-time moderation, and in that situation batching reduces costs. Batching here means putting multiple messages into the context of one prompt and asking Claude to assess which of them should be moderated. The site can gather the day's comments into groups and send each group as one prompt to a model such as `claude-haiku-4-5-20251001`.

The approach fits only when a delay is acceptable. Larger groups can lower costs further but might slightly decrease quality, and `max_tokens` might need to rise to fit longer replies.